**Tearing down a whole federation setup from CI: what order, and is it safe to retry after a partial failure?**

Archive the rules first. In Claude Platform's Workload Identity Federation (WIF), archiving a federation issuer or a service account returns `400` as long as a live federation rule references it. Retrying is safe, because archiving is an idempotent soft delete and archiving something already archived succeeds. In the Python SDK, with an `org:admin` OAuth token:

```python
client = anthropic.Anthropic()

client.organization.federation.rules.archive("fdrl_01ABCDEFabcdef0123456789XY")
client.organization.federation.issuers.archive("fdis_01ABCDEFabcdef0123456789XY")
client.organization.service_accounts.archive("svac_01ABCDEFabcdef0123456789XY")
```

If several live rules point at the same issuer or account, archive each of them before the last two calls.